**Claude for Teachers: Eligibility and Contents**

Claude for Teachers is an Anthropic offering for educators who work in K-12 schooling, meaning kindergarten through twelfth grade, in the United States. Anthropic announced in its changelog, the running record of product updates on claude.com, that the offering is free for verified US K-12 educators. Two conditions govern that price: the educator must be a K-12 educator in the US, and the educator must be verified.

A verified teacher receives three things. The first is premium Claude capabilities. The second is a library of teaching skills. The third is a link to evidence-based curricula, which Anthropic describes as mapped to standards in all 50 states.

The standards side of the offering rests on the Learning Commons connector. Through this connector, Claude can draw on academic standards from every one of the 50 states. Its reach extends below the level of the standard itself, to the smaller learning competencies that sit under each standard.

Anthropic also states a data setting for these accounts in one sentence: "Training is off for verified teacher accounts." The statement covers accounts held by verified teachers, the same group that qualifies for free access to Claude for Teachers.